**Proving that a freshly scaffolded agent works**

To show that a service's session store functions, a message is sent via the chat route, the session is reloaded, and the transcript must contain that turn. The check builds on a simpler one: an agent made from the stub backend and `FakeClient([text_message("hello")])`, taken from `commerce_common.testing`, must return a `text_delta` event for a single message. Linting comes before both, with type checking if the project has it, and a real-client turn follows when credentials exist. Together these form part of the verify step of the commerce-builder plugin's `/scaffold-commerce-agent` command in anthropics/commerce-agents.